**I copied a toolset with the `auto` policy. Does my Rust app have to do anything at runtime?**

*The snippet came from a teammate. My plan was to start a Managed Agents session and wait for the result.*

Yes, your app has a job to do. This code makes `auto` the agent toolset's default permission policy:

```rust
let toolset = BetaManagedAgentsAgentToolset20260401Params::new()
    .default_config(
        BetaManagedAgentsAgentToolsetDefaultConfigParams::new()
            .permission_policy(BetaManagedAgentsPermissionPolicy::auto()),
    );
```

Under `auto`, a tool call can pause for your approval, and the loop in which your application streams the session's events is what answers it. You write the approval logic, which asks a person or applies your own rule. When nobody is watching the run, deny; never allow every paused call. The types are beta and come from `anthropic::types::beta::agents`.